**If a server-tool request in my Claude batch comes back paused, must the follow-up go through another batch? I'd rather finish it right away.**

Usually you can choose. In the Message Batches API, a result with `stop_reason: "pause_turn"` means that the turn did not complete. To continue it, submit the paused assistant content in a follow-up request, following the `pause_turn` continuation pattern. That follow-up can be another batch request or a synchronous Messages API request, so a synchronous call suits your case.

There is one exception. If the original request enabled Resumable Messages, a beta feature, continue the paused result in a later batch instead, and send its resumption token along with the paused content.